**How to turn on computer use in the Claude Code CLI**

Computer use lets Claude click, type, and see the screen on a Mac. It ships as a built-in MCP server named `computer-use`, and it stays off until you enable it.

**Before starting.** You need macOS 14 or later, an interactive session, and a Pro, Max, or Ultra plan. Team and Enterprise plans have it in public beta, with Claude Code v2.1.336 or later, once an Owner has turned it on. On Windows, computer use is found in the Desktop app, which supports macOS and Windows.

1. In a project where `computer-use` shows as disabled, run:

```text
/mcp
```

2. Select `computer-use` and choose **Enable**. If **Turn on computer use?** appears, choose **Turn on**.

3. When Claude first tries to use the computer, a prompt with links to System Settings asks for two permissions. Screen Recording lets Claude see the screen. Accessibility lets it click, type, and scroll, and its location varies by macOS version:
   - On macOS 27.0 to 27.2, look for **Device Control and Data Access**.
   - On macOS 27.3 or later, open **System Settings > Privacy & Security > System & App Protection Override**, click **+**, add your terminal app, and click **Override System Protections**. This lets the terminal app control your whole Mac. Avoid **Choose Apps**, which leaves Claude unable to click or type reliably. If you already clicked it, remove the terminal app from the list and add it again with **+**.

4. With both permissions granted, select **Try again** in the prompt. macOS may require a restart of Claude Code after you grant Screen Recording.